An event-planning agent on the Claude API searches venues, checks dates through tools and then writes a shortlist. One teammate's stopwatch says it responds in two seconds, and another's says forty. Both readings are honest, because they stop at different moments.

Latency tuning with `/claude-api latency-optimize` offers two candidate metrics. Time to first output (TTFT) stops when the first text or tool call appears, after any thinking, which explains the two-second figure. Time to last token (TTLT) runs until the full task is finished, counting every model call and every tool run, which explains the forty.

The team has to choose one before comparing changes. Organizers can do nothing until the shortlist is complete, so the whole task's time, TTLT, matches their wait. TTFT is the better choice when someone watches the reply stream in.